**Certificate lines in the Claude Code debug log**

The debug log that `claude --debug` produces has one confirming line for each certificate file Claude Code loaded:

```text
CA certs: Appended extra certificates from NODE_EXTRA_CA_CERTS (/etc/ssl/certs/corp-ca.pem)
mTLS: Loaded client certificate from CLAUDE_CODE_CLIENT_CERT
mTLS: Loaded client key from CLAUDE_CODE_CLIENT_KEY
```

The first covers a custom CA (Certificate Authority) file. The other two cover the client certificate and private key for mutual TLS (mTLS). When Claude Code can't read one of these files, a `Failed to read` or `Failed to load` line takes its place and gives the reason.